A research nurse will record blood pressure and pulse at every visit of a drug trial, and she asks how those readings will be summarized. The safety analysis plan generated by the clinical-trial-protocol skill, from Anthropic's life-sciences repository, handles vital signs in three ways. At each time point it gives the mean and standard deviation (SD). For change from baseline it gives the mean change with a 95% confidence interval (CI). It also counts outliers, meaning the frequency of values outside normal ranges. The skill offers two thresholds as examples: systolic blood pressure (SBP) >180 mmHg and heart rate (HR) >120 bpm. If her protocol adopts those example limits, a pulse of 125 bpm counts as an outlier, while one of 110 bpm still enters the mean for that visit.